**Q: First time hand-writing a tool-use loop with the Anthropic Python SDK. What do I append after each response?**

Append the whole response content as an assistant message, then collect the blocks whose `type` is `"tool_use"`. If there are none, stop. Otherwise append one user message containing a `tool_result` block for each call, matched by `tool_use_id`. Here `MODEL`, `TOOLS`, `messages` and `execute_tool` (your function that runs a tool) are yours to define:

```python
for _ in range(6):
    r = client.messages.create(
        model=MODEL, max_tokens=2048, tools=TOOLS, messages=messages
    )
    messages.append({"role": "assistant", "content": r.content})
    calls = [b for b in r.content if b.type == "tool_use"]
    if not calls:
        break
    messages.append({
        "role": "user",
        "content": [
            {
                "type": "tool_result",
                "tool_use_id": tu.id,
                "content": execute_tool(tu.name, tu.input),
            }
            for tu in calls
        ],
    })
```

The `range(6)` caps the loop at six turns.